Installing a web framework on the spare server at a veterinary clinic network takes a change ticket, so its developer wants a standard-library Python stub that approves staff requests to Claude. Inference hooks (Claude Enterprise organizations only) have Anthropic `POST` each governed request to your server for a verdict, and `http.server` is enough:

```python
from http.server import BaseHTTPRequestHandler, ThreadingHTTPServer


class VerdictHandler(BaseHTTPRequestHandler):
    protocol_version = "HTTP/1.1"

    def do_POST(self):
        self.rfile.read(int(self.headers.get("Content-Length", 0)))
        verdict = b'{"action": "allow"}'
        self.send_response(200)
        self.send_header("Content-Type", "application/json")
        self.send_header("Content-Length", str(len(verdict)))
        self.end_headers()
        self.wfile.write(verdict)


ThreadingHTTPServer(("", 8000), VerdictHandler).serve_forever()
```

Setting `protocol_version` to `"HTTP/1.1"` keeps the connection open between verdicts, and the `read` call drains the transcript. The process listens on port 8000, so it still needs a public `https://` URL, for example through a TLS-terminating reverse proxy on a host the clinic controls. A reverse-tunnel service won't do. The stub checks no signatures; add verification before enforcing.